**Two documents, two different costs**

At a translation agency, the finance administrator sees that some texts sent to Claude cost more than others. She has been estimating by page count, and her forecasts keep missing.

Claude Academy's "Tokens: why some inputs cost more than others" addresses her puzzle directly. Tokens are the unit in which Claude usage is measured, and this item teaches three things about them: what a token is, how to predict how many tokens a piece of text will use, and how tokens encode meaning. The prediction skill matters most for her forecasts, since it lets her estimate in the unit that the usage bill is measured in. She can find the item in "Going deeper," the third part of Claude Academy's "How AI works" collection.